**Q: Translating a Claude tool runner setup between languages, I keep looking for a `tools` field. It's there in all of them, isn't it?**

It's there in four. Python, TypeScript, PHP and Ruby accept a `tools` parameter when you create the tool runner, the beta helper that executes Claude's tool calls. The other three SDKs take the tools elsewhere:

- **Java** adds them one at a time on the `MessageCreateParams` builder, as in `.addTool(getWeather).addTool(calculateSum)`.
- **C#** passes the list to `client.Beta.Messages.ToolRunner` as the second argument, after the `MessageCreateParams` object, for example `[getWeatherTool, calculateSumTool]`.
- **Go** puts it first. `client.Beta.Messages.NewToolRunner` receives a `[]anthropic.BetaTool`, such as `[]anthropic.BetaTool{getWeather, calculateSum}`, followed by `anthropic.BetaToolRunnerParams`.

C# and Go are the pair to watch when porting, since their argument orders are opposite.